A single phrase can be enough to turn an avatar edit into a full regeneration. According to the QuickDesign skill in anthropics/claude-plugins-community, `nano-banana-2` re-renders the image to fit its idea of a TikTok aesthetic when the prompt contains certain wording, with nothing else needed to set it off. The wording its avatar reference flags for this is "Photo-realistic Instagram/TikTok creator clip aesthetic".